A marketing technologist wants to give Claude one more add-on in the campaign team's Slack channel while keeping the two it already has. Sending only the new one would remove the others.

In the Claude Tag beta organization API, these add-ons are Plugins held by a Bundle, a set of grants attached to Slack channels or workspaces. She first reads the current identifiers, then posts the complete list of three in `plugin_ids` to the same path:

```
GET  /v1/organizations/claude_tag/bundles/{bundle_id}/plugins
POST /v1/organizations/claude_tag/bundles/{bundle_id}/plugins
```

The full list is needed because `plugin_ids` replaces the whole list. Null or an empty list clears it, and leaving the field out changes nothing. Each Plugin the update adds must be available to the organization, while a Plugin the Bundle already holds can always be kept. A Bundle managed in claude.ai refuses the update with 400.